Modes in a Claude API application, such as a planning mode and an editing mode, should run on one fixed tool set. Swapping `tools` per mode invalidates the entire prompt cache, because tools render at position 0. Two cache-safe designs exist. In the first, Claude gets a tool that records the mode transition. In the second, the application passes the current mode as message content, which lands after the cached history and leaves that history valid.